Progressive disclosure through a `references/` folder is supported by the `skills/*/SKILL.md` format, and the Claude Cowork interface shows skills and older slash commands under one "Skills" concept. For those reasons, Anthropic's create-cowork-plugin skill has Claude scaffold new plugins with skills. The older approach, one `.md` file per slash command, remains functional and is built only when a user explicitly needs it. That legacy format lives in a directory named `commands/`.